Changing between fullscreen and default rendering in Claude Code requires a restart of the process. Some sessions can't be restarted safely, either because background work would be abandoned or because restrictions wouldn't reach the new process. In those sessions Claude Code refuses, keeps the current renderer, and stores no new preference. The command behind this behavior is `/tui`, used in two forms:

```text
/tui fullscreen
/tui default
```